Owners adding a channel or a workspace in Claude Tag can choose among Inherit, Allow, Channel only and Restrict right on the form. This up-front choice came with Claude Code 2.1.274 (September 17, 2026), which extended both the Add channel form and the Add workspace form in Claude Tag's admin settings with a setting called Guests.